A process restarts, reloads a saved Claude API conversation, and computes `system` and `tools` from scratch. The message history is identical, yet preserved thinking breaks, since the prompt and tool definitions that preceded the `thinking` blocks have both changed. A connector that arrives on request 2 produces the same result. Persist the prompt and tool text as sent, then resend it after every restart and every model switch. This combined break is named `system_and_tools_changed`, and its kind is `multiple`.